**Which proxy variables the tunnel stack needs**

A developer at a grocery delivery service is deploying an MCP tunnel for Claude Enterprise in front of an order-lookup MCP server. Outbound traffic must use the company proxy, so he copies the usual block of proxy variables from another service, complete with a long list of internal hosts to bypass.

The MCP tunnel needs just one of them. Both the setup component and the tunnel client take the forward proxy's address from `HTTPS_PROXY`, and the address starts with `http://`. As a Docker Compose `environment` line, it looks like this:

```yaml
HTTPS_PROXY: http://proxy.example.corp:3128
```

`HTTP_PROXY` must not be set, so that line goes. The bypass list in `NO_PROXY` can go as well, because only connections to Anthropic use the forward proxy.